Unfamiliar placeholders, or uncertainty about which tools are connected, can be looked up in CONNECTORS.md, a file that accompanies one of Anthropic's knowledge-work plugins. Ten outside tools are listed as MCP server integrations for that plugin: Ahrefs, Amplitude, Canva, Figma, HubSpot, Klaviyo, Notion, Similarweb, Slack and Supermetrics. The plugin in question is Marketing, in the anthropics/knowledge-work-plugins repository.